**Q: Return type of the memory store retrieve call?**

It's a `BetaManagedAgentsMemoryStore` object. Calling the Claude API's beta Retrieve a Memory Store endpoint, `GET /v1/memory_stores/{memory_store_id}`, gives you back one such object, and its `type` field reads `"memory_store"`:

```json
"type": "memory_store"
```

The object represents a Claude Managed Agents memory store, meaning a named container for agent memories with workspace scope. Alongside `type`, the example 200 response carries the store's `id`, `name`, `description` and `metadata`, plus the timestamps `created_at`, `updated_at` and `archived_at`. The store you get is the one whose `memstore_...` ID you supplied as `memory_store_id` in the path.